The Claude Security GitHub Actions job fails by default when a pull request's branch is in another repository, such as a fork. The plugin's CI guide calls these external branches and gives the reason for the default: the author of such a pull request needs no push rights to your repository, yet could steer the scan to run the branch's code and spend your model credential.